**The bucket worked for workspace A, so nobody looks at its key when I add workspace B, correct?**

*We use customer-owned storage on Google Cloud Storage with Enterprise Frontier Safeguards (beta). A teammate wants to replace the bucket's default encryption key now that the first attach is behind us.*

That's incorrect, and the key should stay as it is. The setup file sets the bucket's default key, and you shouldn't change it. Every time you attach the bucket to a workspace, Anthropic checks that the default key is the same one the bucket had when you activated it. After a swap, the Claude Admin API attach request for workspace B would return a 400 error with the code `storage_verification_failed`. If your team wants another key, contact your Anthropic account team.